JAKALA's AI Factory is the flagship offering of the Milan data and AI company, an integrated delivery model combining proprietary data infrastructure, in-house AI products, and production agents, with Claude as its reasoning engine. Marco Di Dio Roccazzella, Global Managing Director of JAKALA's Data and AI Business Line, placed it at the center of the company's plans: "The roadmap is not about adding more AI to JAKALA. It is about making the AI Factory the reference operating model for enterprise AI transformation in Europe."